Priya's team has an internal tool that spins up a fresh development machine and prints its address. Each time, she copies that address and types it into a new SSH connection in Claude Desktop.

The `sshHostCommands` setting removes the copying. It adds SSH connections to Desktop's environment selector whose host comes from a command. When Priya creates the connection, or creates another machine for it, Desktop runs the entry's command on her own computer and connects to whichever host the command prints.

She adds this to her user settings, `~/.claude/settings.json`, with her tool in place of `acme-dev create`:

```json
{
  "sshHostCommands": [
    {
      "id": "devbox",
      "name": "Dev box",
      "command": "acme-dev create"
    }
  ]
}
```

Only the desktop app reads the key. It needs Claude Desktop v3.6556.0 or later on macOS or Linux, or v4.16336.0 or later on Windows, signed in with a Claude account.